**Q: If I deny a connector request through Claude's Admin API, the connector gets blocked automatically, correct?**

No, that part is your choice. Claude's Admin API lets an admin approve or deny a connector request, and the admin decides whether a denial also blocks the connector. You can turn down a request and block the connector with it, or turn down the request without the block.

Approving and denying are writes, so they need the `write:connector_requests` scope. Anthropic announced these connector endpoints on December 9, 2026, in beta for Claude Enterprise plans, and HIPAA organizations aren't included in that beta.